**`uv run evals` in the StockPilot workshop**

`uv run evals` runs the evaluation tasks for StockPilot, the Code with Claude 2026 workshop on decomposing an inventory agent. With only `--agent starter` it runs the full suite of 12 tasks, which takes about 5-8 minutes. Adding `--task` limits the run to one task or to a comma-separated subset. The `--compare starter` form compares the before agent, which is the original, against the starter agent.

```bash
uv run evals --agent starter
uv run evals --agent starter --task F3
uv run evals --agent starter --task F1,F2,F3
uv run evals --compare starter
```